It is late afternoon, and Dele, a logistics analyst, has a long carrier comparison to start, two smaller jobs waiting and a train to catch. He also rebuilds the same report every Monday.

Anthropic's Claude product overview lists features for each of these. Claude can give a quick answer or take on a long, complex task that keeps working after the user closes their laptop, so the comparison can continue while Dele travels. Parallel tasks let him run several tasks with Claude at the same time, which covers the two smaller jobs. Scheduled tasks are work that Claude runs again on a schedule the user chooses, such as every Monday. With voice, Dele can talk to Claude instead of typing.